With a pitch two days away, a junior banker has a list of potential buyers and must summarize each company briefly enough for a managing director to skim. The strip profile/business overview creation Skill in Claude for Financial Services is built for this. It creates concise 1-2 page company summaries for pitch books and buyer lists, with key metrics and investment highlights.

The outputs are a company profile presentation with an executive summary, a business overview document with key metrics and positioning, and an investment thesis summary with growth drivers and risks. For listed buyers, the suggested sources of fundamentals are FactSet, CapIQ, or Daloopa. For private ones, PitchBook is suggested for fundamentals and developments. Claude selects the Skill automatically when the request is relevant. It is in research preview and available only to Claude for Financial Services users granted access from the waitlist.